Claude Models on Google Cloud (Anthropic managed) has OpenTelemetry tracing available for both the Messages API and Managed Agents. Neither API carries a model restriction, so all Claude models can be traced. OpenTelemetry, often shortened to OTel, is a vendor-neutral standard for traces, which are records of a request broken into steps called spans. The "(Anthropic managed)" part of the name matters, since the Google managed offering lists tracing for the Messages API alone.